Designing a database table before he has API access, a backend developer named Obinna needs to know which columns describe each place his company's Claude Plugins come from. Guessing names would mean a migration later.

List Plugin Marketplaces (`GET /v1/organizations/plugin_marketplaces`) in the Claude Plugins API returns, inside `data`, plugin marketplace objects with ten fields:

- `id`, `name`, `type`, `created_at`
- `owner`, `source`, `default_installation_preference`
- `sync_status`, `last_sync_ended_at`, `last_sync_read_sha`

`type` is always `"plugin_marketplace"`, so it needs no lookup table. Four columns must allow null: `default_installation_preference` (null for a member's personal marketplace) and the three synchronization fields. The API works for Claude Enterprise organizations only, and is unavailable to Claude Platform (Claude Console) organizations and organizations with HIPAA readiness enabled.